**My federated workload runs fine in our default Claude workspace but not in staging. I thought service accounts were org-wide?**

They don't get every workspace automatically. In Workload Identity Federation (WIF), a federated token can act in a workspace only when its service account is a member there. Each account is implicitly a member of the organization's default workspace, which explains why that one works, but staging needs an explicit membership.

The Admin API manages these memberships with an `org:admin` OAuth token:

```
GET    /v1/organizations/service_accounts/{service_account_id}/workspaces
POST   /v1/organizations/service_accounts/{service_account_id}/workspaces
DELETE /v1/organizations/service_accounts/{service_account_id}/workspaces/{workspace_id}
```

Check the current memberships with `GET`, then add staging with `POST`. Also confirm that the federation rule is enabled in that workspace.